**Finance wants our Claude Opus 5.5 coding spend cut hard. What would turning effort down from `high` actually save, and what would we give up?**

Anthropic measured this on its SWE-bench Pro subset in runs of September 19 to 20, 2026, averaging two runs per effort setting. With `high` as the baseline, Claude Opus 5.5 at `medium`, which is its default, cost about 70% as much per task and scored about 2.5 points lower. At `low`, it cost about a third as much and scored about 8 points lower. The ratios come from unrounded costs.

SWE-bench Pro is a public benchmark that models might have seen in training, so treat these figures as a guide and confirm the tradeoff on your own coding tasks.